Queries q1, q2 and q3 of an escalated `/math-proof:siege` round (math-proof plugin) are identical by design. Under the Closing rule the judge saves the closing task, a request to prove or refute the chain's missing statement, as q1 and copies it byte for byte with `cp` to q2 and q3. All three are attempt queries, with this first line:

```
kind: attempt
```

The skill's reasoning is that independent attempts at one well-posed statement are worth more at this stage than one attempt each at three statements.